Enterprise Frontier Safeguards (EFS, in beta) should be planned around one bucket for Sealed Safety Data, Transcripts and Safety Cases. Sealed Safety Data is encrypted prompts, responses and model reasoning that your team can't read, and a Transcript is a readable copy of a prompt and response. When a Claude workspace uses both **Sealed Safety Data storage** and **Safety Case and Transcript storage**, select the same bucket for each. A different bucket might not receive Transcripts and Safety Cases, even if the save succeeds.